Dev's product-comparison feature normally finishes in about ninety seconds, using a lead Claude agent and a few helpers on `claude-fable-5-1`. He gave the team a 45-second allowance on its shared clock line, and the answer arrived after the allowance had passed.

The Claude Cookbook's notebook on multi-agent latency, which defaults to `claude-fable-5-1`, warns about this outcome. A latency budget, the second number in a clock line such as `[elapsed 252s / 600s]`, suits longer tasks better than brief ones. When the whole task takes a minute or two, half of that leaves little room to do any of the work, and the model may overrun the budget rather than abandon the task.

If sooner is simply better for Dev, the notebook's other option is latency pressure, a single time-matters sentence that needs no tuning. Expect the effect to vary on Claude Opus 5 and earlier, where the approach is not fully tested.